# Scopes and the `403` response in MCP servers

A scope is a named permission carried by an OAuth access token. The example servers in the Model Context Protocol (MCP) authorization guide require one called `mcp:tools`.

A protected server tells clients what it needs through the challenges in its `401` and `403` responses. Where the SDK makes it possible, each challenge should include both `resource_metadata` and `scope`, naming every scope the operation requires at once. One scope stays out: `offline_access` belongs neither in challenges nor in `scopes_supported`, because an MCP server doesn't need refresh tokens.

When all tokens receive a `403`, look first for an `insufficient_scope` error in the response. Its presence means the token's `scope` claim doesn't contain the required scope. The cause may be the token's format. The claim may arrive as a string named `scope`:

```json
{ "scope": "mcp:tools" }
```

Some authorization servers use another claim name such as `scp`, or send an array:

```json
{ "scp": ["mcp:tools"] }
```

The remedy is to change the code that reads the claim. If tokens carry a shorter name than the one clients request, convert it to the full name in that same place.

A `403` without `insufficient_scope` points elsewhere: the server might have refused the `Host` or `Origin` header. Status codes vary by stack for a refused `Host`. The MCP Python SDK responds with `421`, and ASP.NET Core, which C# servers use, responds with `400`.